**The "Hand over one ongoing job" exercise for Claude Tag**

"Hand over one ongoing job" is an exercise in Claude Academy's introductory Claude Tag course. It takes place in a channel for the work, and the first check comes after a few days. The exercise is done when three things are true: the ownership message is posted in the channel, Claude has acted on it once without being asked, and Claude has brought the person one decision instead of making it.